Server-to-Server (S2S) OAuth is the Zoom app type for backend automation, and its access tokens expire quickly. The Token + Scope Playbook in the partner-built Zoom plugin, part of Anthropic's knowledge-work-plugins repository, gives two pieces of advice for handling them: refresh the tokens on the server, and cache them with a buffer. This guidance appears in the playbook's fourth step, "Token Expiry and Refresh".